**Where Claude Code stores account details and per-project state**

Account details, per-project state, and MCP servers of `user` and `local` scope all live together in one Claude Code file in your home directory. When you troubleshoot it, keep in mind that `.mcp.json` and the `settings.json` files are distinct from it. Losing its contents can mean adding those MCP servers again with `claude mcp add` and signing in again if Claude Code asks. The file is `~/.claude.json`.